**Q: We've agreed to keep our Zoom App's OAuth tokens on the backend, but the team is arguing about which store to use. Is there a recommended choice?**

It depends on how the app is deployed. The Zoom Apps security guide in the partner-built Zoom plugin (`anthropics/knowledge-work-plugins`) matches four server-side options to four setups. Redis suits multi-instance servers in production, since it is fast, scalable and supports TTL (time-based expiry). An encrypted session works for a simple app on a single server, though it is tied to the server process. Serverless apps on Firebase or Lambda can use Firestore or DynamoDB, which are persistent and managed. For complex apps with user accounts, the guide suggests an encrypted database, which gives full control and is encrypted at rest.